**We wrap both `git` and the session launcher on our Claude Code self-hosted runners. What did 2.1.341 require from those wrappers, and what did it add for health checks?**

Claude Code 2.1.341 changed the git commands that start a session, so a `git` wrapper must allow new ones such as `symbolic-ref`, `for-each-ref`, `version` and fetches into `refs/worktree/`.

It also changed how sessions with very long tool lists start. A wrapper script must pass on `--session-args-file`, `--sdk-url` and `CLAUDE_CONFIG_DIR`, and it must start version 2.1.341 or newer.

On the health side, the release added `--health-host 127.0.0.1` and a `/readyz` page on the orchestrator.